After installing Anthropic's financial services plugins in Cowork, Mei looks for a switch to turn them on and finds none. She is a portfolio manager with a valuation due this afternoon, and she wonders whether the installation worked.

No switch is needed, because installed plugins activate automatically. Their Skills, the task-specific capabilities such as building a valuation model, are applied when they are relevant to what she asks. When Mei wants to choose one herself during a Cowork session, she has two ways to do it: type `/`, or click the "+" button. For her discounted cash flow valuation she could invoke `/dcf [company]`, replacing the bracketed part with the company's name. A qualified professional should review the AI-generated result before it is used in decision-making.